**Claiming self-hosted work items without the full worker**

Sometimes a self-hosted environment for managed-agents sessions needs only a stream of claimed work items, with the handling left to your own code. In the Anthropic TypeScript SDK, a beta async iterable provides this: each iteration hands you one claimed item, and that item is stopped as soon as the loop body finishes, so finish its work inside the body. This polling-only helper is the `WorkPoller`, created with `client.beta.environments.work.poller(...)`.

```ts
const poller = client.beta.environments.work.poller({ environmentId, environmentKey });
for await (const work of poller) {
  console.log(work.data.type);
}
```